Hours into a database migration, an agent that already summarized its early work has filled its history again. The developer plans to strip out the old summary, summarize the remainder, and switch on `context_management` in the same call for extra trimming.

Both steps are wrong for on-demand compaction on the Claude API (beta `compact-2026-09-04`). To compact again, leave the current `compaction` block at the start of `messages` and add the field to that request:

```json
"compaction": {"type": "summarize"}
```

When the response returns a new block, drop the messages that request carried, the old block included, and put the new block first. All later requests send only the newest block, since more than one returns a 400.

The `compaction` field and `context_management` must not appear in the same request, so the agent's request builder needs to omit `context_management` whenever it compacts.